Setting up a service account for an organization takes a POST to /v1/organizations/service_accounts, while a GET to that path lists the existing accounts. Reading a single account uses GET on /v1/organizations/service_accounts/{service_account_id}, and changing it uses POST on that URL. In the Anthropic Python SDK, the listing arrives as `SyncPageCursor[ServiceAccount]` and the other three requests produce a `ServiceAccount`. These are the `create`, `list`, `retrieve` and `update` methods of `client.organization.service_accounts`.

```python
# client: SDK client; params: request parameters
new_account = client.organization.service_accounts.create(**params)
accounts = client.organization.service_accounts.list(**params)
```